**Ownership of memory versions**

Memory versions in Claude Managed Agents, the immutable `memver_...` records that each change to a memory produces, belong to the memory store and not to the individual memory. A memory store is the beta container for information an agent keeps across sessions. Since the store owns the history, deleting a memory does not delete its versions. The audit trail therefore includes deleted memories, subject to retention: each version is kept for 30 days after it is written.